**One Python handler serves sessions from several teams in Claude Managed Agents. Some enable async tools, some don't. Can it tell which is which, and should it reject values it doesn't know?**

It can tell from the session response. Check `async_tools` there (`asyncTools` in Java and PHP, `AsyncTools` in C# and Go) and choose how to answer calls accordingly:

```python
uses_async_tools = session.async_tools.type == "enabled"
```

Here `session` is the session response. When async tools (beta) are enabled, act on each call's own event instead of waiting for `session.status_idle`.

Don't reject the unfamiliar. Your handler should tolerate a `type` (`Type` in C# and Go) or any field inside `async_tools` that it doesn't recognize, so avoid strict validation that fails on either.